Reserves, ASC 450 and board-memo framing belong to in-house litigation work and are, in the view of Anthropic's litigation-legal plugin, the wrong frame for a lawyer practicing alone. A solo user therefore does not get a shortened in-house interview. The questions turn to caseload, client expectations, contingency or retainer economics and tracking of SOL (statute of limitations) dates, with the case-theory and brief-style sections coming afterward. This separate solo path is one branch of the `cold-start-interview` skill in the anthropics/claude-for-legal repository.